**Q: I thought Claude Code's slash commands were limited to the built-in ones plus skills. Can an MCP server add commands too?**

Yes. Besides built-in commands and skills, Claude Code has another source of commands: an MCP server can expose prompts, and those prompts appear as commands in Claude Code. They are called MCP prompts. Whether you get any depends on the server, since exposing prompts is something a server can do and not every command comes from one.

To set up the servers a project needs, run `/mcp`. To see which commands are available to you, type `/` at the start of a message, and add letters after the slash to filter the list.